# Diagnosing requests that succeed but behave unexpectedly: Claude via an OpenAI SDK

Anthropic's OpenAI SDK compatibility layer rejects some inputs outright, yet most other unsupported fields are dropped with no error at all. The entries below cover cases where a Chat Completions call to the Claude API returns normally and the result still surprises.

**Tool arguments don't fit the function's schema.**
Cause: the `strict` parameter for function calling has no effect in this layer, so nothing guarantees that tool use JSON follows the schema supplied.
Fix: switch to the native Claude API with structured outputs when the schema must be enforced.

**Changing `reasoning_effort` makes no difference.**
Cause: the layer ignores that parameter.
Fix: remove it, and don't record it as a variable in test results.

**An instruction added late in the chat seems to apply from the start.**
Cause: system and developer messages are hoisted. Wherever they were placed, they are joined together and sent as the top-level `system` field.
Fix: the native Claude API offers mid-conversation system messages for instructions that need to arrive partway through.

**Generated text lacks the text watermark.**
Cause: depending on the model, a request with `temperature` or `top_p` set to something other than the Claude API's default might produce text without the watermark.
Fix: if the application counts on the watermark, send neither parameter.

Two of these four fixes lead to the native Claude API. The other two only require deleting fields from the request.